A refactoring agent that should work from the code in its container has no use for web access tools. In Claude Managed Agents it can receive the agent toolset with both of them turned off. The TypeScript value below is passed as `tools` to `client.beta.agents.create()`:

```ts
tools: [
  {
    type: "agent_toolset_20260401",
    default_config: { permission_policy: { type: "auto" } },
    configs: [
      { name: "web_fetch", enabled: false },
      { name: "web_search", enabled: false },
    ],
  },
]
```

Each web tool has its own entry in `configs`, the per-tool list of `agent_toolset_20260401`.